**Do I have to pay for an Opus model to get really long batch outputs, or can the smaller ones do it too?**

Sonnet and Haiku models are covered as well. On the Message Batches API, the beta header `output-300k-2026-03-24` allows up to 300k output tokens on these models:

- Claude Opus 5.5, Claude Opus 5, Claude Opus 4.8, Claude Opus 4.7 and Claude Opus 4.6
- Claude Sonnet 5.5, Claude Sonnet 5 and Claude Sonnet 4.6
- Claude Haiku 5.5

Check the exact version, since Claude Opus 5.6, Claude Sonnet 5.6 and Claude Fable 5.2 are not on that list. The 300k figure is a beta limit for the Message Batches API only. On the synchronous Messages API, Claude Haiku 5.5 and Claude Opus 4.8, for example, stop at 128K output tokens.